A user-role event is the means of continuing a Managed Agents session on Claude Platform on AWS once the session has reached its autonomous limit. That limit is 6 hours of running with no user events, after which the session needs reauthentication. No special event type is reserved for the job, because any event with the user role will do. The rule is one of three ways in which Managed Agents on this Anthropic-operated AWS service differs from the first-party API.